Lucia is an analyst at a regional transit agency, building an internal page of ridership graphs with Claude Code. She is comfortable with the numbers but unsure about layout and about whether her chosen colors work together.

Claude Code 2.1.198 added a skill for this kind of work, `/dataviz`. It supplies design guidance for charts and dashboards. It also includes a runnable color-palette validator, a check that can be executed against a palette. Lucia invokes the skill as a slash command in her session:

```
/dataviz
```

The skill's two parts line up with her two doubts: the guidance covers how her ridership charts and the dashboard around them are designed, and the validator covers the palette. Since `/dataviz` first appeared in 2.1.198, she needs that version of Claude Code or a newer one to use it.